A school administrator built a skill for producing parent newsletters. Every test prompt he drafted for it names the newsletter outright in the same polite tone, and he suspects the teachers will ask in other ways.

The skill-creator skill in Anthropic's claude-plugins-official GitHub repository addresses this under should-trigger queries, the 8-10 eval prompts that are expected to make Claude invoke the skill. Its stated goal for them is coverage. The set should hold different phrasings of the same intent, some formal and some casual. It should include cases where the user never names the skill or the file type but clearly needs it. It should also contain some uncommon use cases, plus cases where the skill competes with another skill and should win. For the administrator, one entry could be a hurried note asking for "something to send home about field day", marked `"should_trigger": true`.